**Sending an access token to a gateway that acts as a resource server**

By default, Claude Desktop on 3P sends the user's ID token to the inference gateway, and that token's audience (`aud`) equals the desktop app's `clientId`. A gateway, proxy or server that validates as an OAuth resource server calls for an access token, whose audience must be that gateway, proxy or server. To switch, change `bearerTokenType` from `id_token` to `access_token` inside `inferenceGatewayOidc`, a deprecated key that still works.

```json
"inferenceGatewayOidc": {
  "clientId": "<client-id>",
  "issuer": "<issuer>",
  "bearerTokenType": "access_token"
}
```